**`Anthropic\Client` and `Anthropic::Client`: key headers in PHP and Ruby**

`Anthropic\Client` (PHP, argument `apiKey`) and `Anthropic::Client` (Ruby, argument `api_key:`) send the Claude API key as `Authorization: Bearer` on API version `2026-10-21`, including a key from `ANTHROPIC_API_KEY`. Their AWS counterparts, `Anthropic\Aws\Client` and `Anthropic::AWSClient`, do so for the key argument and `ANTHROPIC_AWS_API_KEY`. `Anthropic\Foundry\Client` and `Anthropic::FoundryClient` send `x-api-key`. `Anthropic\Bedrock\MantleClient` and `Anthropic::BedrockMantleClient` used bearer tokens already.